**Which MCP servers an agent can reach in a shared session**

A lead agent can't call a GitHub MCP server that its researcher subagent uses, even though both work in the same Claude Managed Agents (beta) session. Access follows the agent definition, and only the researcher's definition declares that server. An agent created on the fly without a saved definition, called an inline agent, takes its servers and tools from the session's own agent instead. The rule behind both cases is that MCP servers are agent-scoped.